**Looping over our child orgs with a valid parent key, one gives 404 from the Access Transparency log. That team turned the feature off last year, so that explains it?**

No, disenrollment doesn't cause it. When an organization stops using Access Transparency, its transparency log (in beta) is still served through the same Compliance API endpoints, and enabling the feature again continues that same log.

With a valid key, `404` can mean there's no log this key can read. The organization may be outside the key's scope, it may not exist, or its log may not have been created yet. Those three cases are indistinguishable by design. A log is created only when the first Access Transparency event after enablement is recorded. A `404` also covers a requested position that isn't available.